**I've worked with geopolitical data feeds for years, and my usual complaint is that I can't tell how old a figure is or what's missing. A colleague told me the World Monitor plugin for Claude is supposed to show that in its answers. Is that correct?**

Your colleague has it right, going by the plugin's listing in the Claude marketplace. The listing says World Monitor includes "skills that keep sources, observation times and data gaps in every answer." Those three items match your concern: sources tell you where the information came from, observation times tell you when it was observed, and data gaps tell you what is missing. The claim is the listing's own, and it applies to every answer. The underlying data, such as country risk or market snapshots, comes from the World Monitor MCP server.